Minutes Conversation Memory, a plugin in the Claude marketplace that records, transcribes and searches meetings, voice memos and dictation on the user's own machine, provides four kinds of components. Its listing counts 34 tools, 11 resources and 6 prompt templates, and it also includes an interactive MCP App dashboard.